What should a project-removal tool do when the call doesn't succeed? A developer at an airline maintenance contractor currently sleeps ten seconds and retries on any error.

For a project in the new projects experience, the Compliance API's Delete project endpoint (Claude Enterprise only) has ordered rules for a result other than 200. The first match wins:

1. An `x-should-retry: false` header: don't repeat the call.
2. A timeout or 5xx: repeat with backoff.
3. A 429: wait at least `retry-after` seconds, then repeat, backing off if the 429 repeats.

A Python decision function keeps that order:

```python
def next_step(timed_out, status, headers):
    if headers.get("x-should-retry") == "false":
        return "stop"
    if timed_out or 500 <= status <= 599:
        return "retry with backoff"
    if status == 429:
        return "wait retry-after seconds, retry"
    return "handle separately"
```

A 403 or 409 falls to the last line; each has its own cause to resolve.